Acting once on `review_due` can come a run later than the first sighting of that state. Take a control in the Compliance API's daily Security posture check with no stored activity and an `attestation` in `state` `review_due`. The first run for the organization yields Look into (row 10), and a placeholder standing in for the activity is stored immediately, unreviewed. The second run reads that placeholder against the same response, yields Expected (row 5), and prompts the single action. This is the sequence for the sample control `oauth_conditional_access`.